**Worked example: following one dictated message on a Claude Max account**

Rosa has a Claude Max plan, one of Anthropic's consumer products. While walking to the station she opens the Claude mobile app and uses dictation, the feature for speaking a prompt aloud in place of typing. She says, "Help me outline a short talk about urban gardens." Some time ago she allowed Anthropic to use her chats to improve Claude. The steps below trace what happens to her message.

1. **Conversion.** Her speech is turned into text. Claude is prompted with that text, just as if Rosa had entered it on the keyboard.
2. **The recording.** After the conversion, Anthropic deletes the audio recording of what she said.
3. **The chat text.** The written sentence about urban gardens is retained according to Anthropic's retention periods, along with the rest of the chat.
4. **Training and her voice.** Anthropic does not use Rosa's voice to train its models.
5. **Improving Claude with her text.** Because Rosa allowed her chats to be used to improve Claude, the transcribed sentence may be used in line with her privacy settings.

Rosa's choice about improving Claude matters only at step 5. The deletion of the audio in step 2 and the exclusion of her voice in step 4 do not depend on that setting. The same handling applies to Claude Free and Pro accounts, while commercial products such as Claude for Work and the Anthropic API have separate documentation.